Limiting which tools Claude may use in Claude Code, or choosing when it must ask before acting, is done in three places: permission rules in your settings, hooks, or the tool list of a subagent. Permission rules, hook matchers and subagent tool lists all refer to a built-in tool by its exact name. A rule about shell commands uses `Bash`, one about targeted file edits uses `Edit`, one about reading files uses `Read`, and one about spawning subagents uses `Agent`.